`organization_binding_mismatch` marks a replayed `thinking` block dropped for arriving from an account that neither produced it nor is linked to the producer. With the beta header on, blocks from Claude Haiku 5.5, Claude Fable 5.2 and Claude Mythos 5.2 are reported this way on the Claude API and, where offered, Google Cloud Vertex AI:

```
{"type": "thinking_dropped", "reason": "organization_binding_mismatch", "path": ...}
```

Claude Haiku 5.5 carries this account binding over from Claude Sonnet 5.5. Blocks from Claude Opus 5.6 and Claude Sonnet 5.6 are bound to their account too, although that has not yet been observed directly.